Refusals and fallback with Resumable Messages is separate Claude Platform guidance that replaces the plain client-side retry loop in one circumstance: the refused request turns on Resumable Messages. The plain loop, which resends an unchanged request to each model in a list until `stop_reason` is no longer `"refusal"`, is the procedure for other requests. For a Claude API request with Resumable Messages turned on, follow that dedicated guidance to handle the refusal.